Two game studios have merged, and their character dialogue tools must become one. The first reaches Claude through Microsoft Foundry, the second through Google Cloud. Both send a long world bible with every request, and the lead engineer fears that reusing it cheaply works only on Anthropic's own API.

Prompt caching, which lets the API resume from a previously processed prompt prefix to cut processing time and cost, is not limited in that way. It is stable on all of these platforms:

- Claude API
- Amazon Bedrock
- Amazon Bedrock (bedrock-runtime)
- Claude Platform on AWS
- Claude Models on Google Cloud (Anthropic managed)
- Claude Models on Google Cloud (Google managed)
- Microsoft Foundry

Both studios' routes are on the list, whichever Google Cloud variant the second one uses. The merged tool can plan on caching the world bible without changing providers for that reason.